**Q: If I escalate a running conversation from another Claude model up to Claude Fable 5.2, does the earlier thinking carry over?**

It depends on the model you're leaving. A switch to Claude Fable 5.2 or Claude Mythos 5.2 from most models keeps the reasoning stored in the earlier thinking blocks. Moving between Claude Fable 5.2 and Claude Mythos 5.2 keeps it too, in either direction.

Two starting points are exceptions: Claude Opus 5.6 and Claude Sonnet 5.6. When a conversation moves from either of those to Claude Fable 5.2 or Claude Mythos 5.2, the earlier reasoning is dropped. An escalation path on the Claude API that begins on one of them should not rely on that thinking being available afterward.